**`TIMEOUT` or `OUT_OF_MEMORY` on Slurm in Binder Gauntlet**

A Slurm job that ends `TIMEOUT` or `OUT_OF_MEMORY` in `sacct` likely had `--time` or `--mem` set too small for its batch, according to the troubleshooting table in Binder Gauntlet's cluster guide (anthropics/life-sciences). The state can be read with:

```
sacct -j <id> --format=State,Elapsed,MaxRSS
```

The advice is to time one small batch first, size the options from that measurement, and split the batch.